**Our admin script deletes pending invites through the Claude API and logs the `id` field from the response. It has worked fine, so is there any reason to touch it?**

Yes, switch it to `invite_id`. In the response of the Delete Invite endpoint (`DELETE /v1/organizations/invites/{invite_id}`), `id` is marked deprecated, and `invite_id` is the field to use in its place. The change won't alter what your script logs, because `id` always has the same value as `invite_id`:

```json
{
  "id": "invite_015gWxCN9Hfg2QhZwTK7Mdeu",
  "invite_id": "invite_015gWxCN9Hfg2QhZwTK7Mdeu",
  "type": "invite_deleted"
}
```

Only the key that the script reads needs to be edited.